A backend engineer is estimating costs for a service, and the project brief says the model processing has to run inside the United States. She needs to know whether that is possible and what it adds. Anthropic offers US-only inference for Claude, meant for workloads that need to run in the US. Inference is the work a model does when it processes a request and produces a response.

Claude's pricing page sets US-only inference at 1.1x pricing for input and output tokens, the units in which the text sent in and the text returned are billed. The multiplier covers both directions, so she applies it to each line of her estimate. Input tokens that would cost $200 at standard pricing come to $220, and output tokens that would cost $500 come to $550.